Rulebooks for forty board games fill the system prompt of a café's tabletop helper. Since the prompt got that large, players who ask how many cards to deal wait while Claude reasons first.

A large or complex system prompt can lead Claude to think more often than a developer wants when adaptive thinking is on, the mode in which Claude decides how much to reason. The prompt can say when thinking is worthwhile:

```text
Thinking adds latency and should only be used when it will meaningfully improve
answer quality - typically for problems that require multistep reasoning. When in
doubt, respond directly.
```

That leaves room for reasoning on a tangled scoring dispute. The model matters, however, because lowering effort can be the better control. On Claude Fable 5.2, lower the effort level instead of adding this prompt, and on Claude Sonnet 5.6 try `low` effort first.